Switching Claude's output from a slide deck to a spreadsheet takes a one-field edit in the skills list, the list of dictionaries that names which Skill Claude should use. The Python examples in the Claude Cookbook's financial Skills notebook keep `"type": "anthropic"` and `"version": "latest"` unchanged for both formats. Replacing the `skill_id` value `"pptx"` with `"xlsx"` selects Anthropic's Excel skill, and a prompt describing sheets then yields a workbook.

```python
powerpoint = [{"type": "anthropic", "skill_id": "pptx", "version": "latest"}]
excel = [{"type": "anthropic", "skill_id": "xlsx", "version": "latest"}]
```